**When the connection dies in the middle of a reply**

Lucia codes on a train with patchy signal. She worries that Claude Code will sit forever on a half-received answer, and she has considered writing a script that kills the process after a while.

Claude Code already runs four independent timers that abort a streaming model response when it goes quiet, so a dead connection fails instead of hanging:

- **First-byte deadline**: no response headers arrive after the request is sent.
- **Event-level watchdog**: no response events parse.
- **Byte-level watchdog**: no bytes arrive on the wire, including SSE keep-alive pings.
- **Body idle timeout**: no bytes arrive, counting the wait for response headers.

Coverage depends on the connection. Only the event-level watchdog is on for every provider by default, at 300 seconds. On the direct Anthropic API, Lucia also has the first-byte deadline and the byte-level watchdog.